An earlier opt-out from global routing, or a contract that requires inference to run only in the US, leaves a Claude Enterprise organization with a setting that is already active and not editable. That setting is US-only inference, which keeps Claude's model processing on United States servers. Such an organization stays on the pricing terms it already has. Questions about the arrangement should be directed to the organization's account team.